`ant auth login`, the interactive sign-in of the Anthropic CLI, issues a token bound to one organization and at most one workspace. The Claude API shows that token only the resources belonging to its workspace. A single login consequently can't cover several workspaces, and the pattern is one named profile (a saved login stored under a name) for each workspace:

```sh
ant auth login --profile <name>
```

Repeat the command with a different name for every workspace in use.